**Showing a checkout flow as a shareable recording**

To show someone how a flow works, such as a checkout from adding an item to the cart through to the confirmation page, you can ask Claude to capture the interaction sequence and save it as a GIF. Watch the result before sending it to anyone beyond your team, because pages where you're signed in may expose account details in the frames. The recording is made by Claude Code's Chrome integration, launched with `claude --chrome` on a direct Anthropic plan (Pro, Max, Ultra, Team, or Enterprise). In plan mode, a permission prompt normally appears before recording starts.